A university lab technician named Devraj looks after the software tools that students use for electronics coursework. Before recommending a Claude add-on for circuit board projects, he wants to know exactly what pieces come with it and which outside service it talks to.

The EasyGerber plugin's page in the Claude marketplace answers this under "What's included." The plugin, which is for AI design, layout, and routing of printed circuit boards, has two components. The first, named Easygerber with a capital E, is a connector, and it connects to www.easygerber.com. The second, written in lowercase as easygerber, is for working with EasyGerber circuit boards.

Because the two names differ only in capitalization, Devraj's note to students spells out the difference: Easygerber is the connection to www.easygerber.com, and easygerber is the piece for the board work itself.